For reading, checking and changing spreadsheets held in Deepcalc, the Claude marketplace offers a plugin under which each change is left waiting on a branch for the person. That rule covers all changes, according to the plugin's marketplace description. The plugin shares its name with the place where the spreadsheets live: it is called Deepcalc, it was made by system operator, and it is marked as Anthropic verified.